**Turning Claude's tool request into an MCP call**

Claude asks for a tool by placing a `tool_use` block, with a `name` and an `input`, in its Anthropic Messages API response. The TypeScript MCP (Model Context Protocol) tutorial client, docs version 2026-07-28, walks through those blocks, stores each `toolUse.input` as `toolArgs`, and forwards the pair to the server:

```typescript
result = await this.mcp.callTool({
  name: toolUse.name,
  arguments: toolArgs,
});
```

What comes back is checked against the tool's declared schema. Both the forwarding and that validation are the work of `callTool`.